**Q: A colleague wants the priciest Claude tier cut from our model × effort grid because it "obviously" costs too much. When is that justified?**

Only when two conditions hold together. First, no cost projection within the documented error band brings that tier's low-effort cell in under the medium-effort cell of the next tier down. Second, no measured or reported token-economy evidence (signs that the tier spends fewer tokens per task) suggests it closes that gap in your workload's regime. If either condition fails, the tier stays in the grid. This test is the cost-plausibility screen, and a tier that meets both conditions is not discarded outright: it moves to the above-grid extension, where it can still be probed later if the extension trigger fires.